Compilation fails in a Java 21 cinema ticketing backend as soon as a developer references `BetaMcp` to hook Claude up to the theater's local Model Context Protocol (MCP) server. The build file lists only the base Anthropic SDK.

The Java client-side MCP helpers, which convert MCP types to Claude API types, ship in a separate artifact, `anthropic-java-mcp`. It requires Java 17 or later and is added next to `anthropic-java`, not in place of it. With Gradle:

```kotlin
implementation("com.anthropic:anthropic-java:3.27.0")
implementation("com.anthropic:anthropic-java-mcp:3.27.0")
```

A Maven build declares the same pair:

```xml
<dependency>
    <groupId>com.anthropic</groupId>
    <artifactId>anthropic-java</artifactId>
    <version>3.27.0</version>
</dependency>
<dependency>
    <groupId>com.anthropic</groupId>
    <artifactId>anthropic-java-mcp</artifactId>
    <version>3.27.0</version>
</dependency>
```

Both dependencies share the group `com.anthropic` and version `3.27.0`. The base SDK on its own supports Java 8, but a project that adds the helpers must run on 17 or newer.